**Pre-warming the prompt cache**

Pre-warming takes the cost of a cold prefix off the user's path on the Claude API. At startup, or on a timer shorter than the cache's lifetime, send the shared prefix with an explicit cache breakpoint on its last block and `max_tokens: 0`, so the model writes nothing. Match the model, thinking configuration, and effort of the traffic that follows. A request with `max_tokens=0` can't stream, so the Claude Cookbook (November 2, 2026) used `messages.create`. In Python, with `settings` holding the real traffic's model, thinking, and effort:

```python
client.messages.create(
    **settings,
    system=[{"type": "text", "text": prompt, "cache_control": {"type": "ephemeral"}}],
    messages=[{"role": "user", "content": "warmup"}],
    max_tokens=0,
)
```